**Q: I ran some evals through skill-creator and can't find the results inside my skill's folder. Where did they go?**

Look next to the folder instead of inside it. The skill-creator skill in Anthropic's `anthropics/claude-plugins-official` repository puts test results in `<skill-name>-workspace/`, a sibling of the skill directory.

Within that workspace, results are organized by iteration, as `iteration-1/`, `iteration-2/` and so on. Each iteration contains a directory per test case, such as `eval-0/` and `eval-1/`. Don't expect the full structure to exist from the start, because the skill-creator tells Claude to create directories as it goes instead of all upfront.